**Asking for test tasks of the right size**

Rashid, a QA engineer, needs sample AWS requests to test a Claude prompt. His draft says only "give me some AWS tasks", which leaves size, format, and count open.

The dataset-generation prompt in the Claude Academy course "Claude with Amazon Bedrock" settles all of these. It describes the tasks wanted, limits their scope, shows an example output format, and states how many objects to generate:

```text
Generate 3 AWS-related tasks that require Python, JSON, or Regex solutions.

Focus on tasks that can be solved by writing a single Python function,
a single JSON object, or tasks that do not require writing much code.

Example output:
[
    {
        "task": "Description of task"
    },
    ...additional
]

Please generate 3 objects.
```

Rashid can use this prompt to build his evaluation dataset, the input examples for testing his own prompt. Three cases suit initial development; production evaluation needs significantly more.